A treasury accountant with a long list of swap legs to reprice asks whether there is a faster route than updating each one separately. TRES Finance has a batch mutation, `setBatchManualFiatValue`, and the tres-asc845-swap-reprice-skill in the TRES Finance plugin for Claude Code describes when it fits. It takes `ids`, a list of subtransactions, and `newUnitValue`, a Float, and it computes the value as `newUnitValue * amount`.

Because a single unit value applies to the whole list, the batch call should only be used when all subtransactions in it should have the same unit price. If the batch call is preferred for speed, the skill says to group the inflows by asset where a uniform per-unit price applies. Its normal path is `setManualFiatValue`, executed one subtransaction at a time.